An earlier version of the Claude CLI binary (the agent helper) keeps sessions in the Claude tab of Claude Desktop on third-party (3P) running after a download of the binary fails. The first sign of the failure can therefore be a message in the claude.ai import wizard. Don't remove the earlier version, because conversations and tasks need it until the download succeeds. In Claude Desktop 19.28495.1 or later, the earlier version works for this only if it is Claude Code 2.1.308 or later.